SEP-2640 (the Model Context Protocol Skills Extension, created 2026-04-23, status Final) ranks skills served over MCP above remote tool invocation in risk, and host applications MUST treat them that way. A skill is a directory of files, at minimum a `SKILL.md` with workflow instructions for an agent. Unlike a remote tool call, such a skill can put bytes written by the server onto the host's filesystem and then direct the model to execute them using the host's own tools.